To tell from Terraform whether an Anthropic Workspace has been archived, check for a `null`: an unarchived Workspace has no archive time, and an archived one reports an RFC 3339 datetime. That value is `archived_at`. The creation time, in the same format, is `created_at`, the Workspace ID is `id`, and the encryption compartment's identifier is `compartment_id`. These four strings make up the read-only attributes of `anthropic_beta_workspace`, a resource in the `anthropics/anthropic` provider.